**One session, a deploy and a draft**

Getting a release note written while a branch is still deploying doesn't take a second session. The client needs three moves: begin the tool when the event for its call shows up, keep messaging the agent during the run, and hand back the result when there is one. Claude Managed Agents, in beta under the header `managed-agents-2026-04-01`, supports this through async tools, which are turned on when the session is created. The Python program in the async tools tutorial implements exactly those moves for a custom tool named `deploy`, and it is meant only for tools whose permission is `always_allow`.